`zoom-webhooks` and `zoom-rest-api` are the two skills that the Zoom plugin (partner-built, in anthropics/knowledge-work-plugins) assigns to the cloud recording path for Meeting SDK bots on Linux. The first covers receiving the `recording.completed` event. The second covers downloading the recording assets through either of two recordings endpoints, one keyed by meeting and one keyed by user:

```
GET /meetings/{meetingId}/recordings
GET /users/{userId}/recordings
```